**Where can `None` bite me when reading Claude model capabilities in Python? Writing tests and want to cover the cases.**

Cover two levels. In the Python SDK's Models API objects, the entire `capabilities` object can be `None`. Even when it is present, some individual entries inside it can be `None`, and `context_management.compact_20260112` is one of them.

```python
m = client.models.retrieve("claude-opus-4-8")
caps = m.capabilities
if caps is None:
    print("no capability data")
elif caps.context_management.compact_20260112 is None:
    print("no compact_20260112 entry")
else:
    print("entry present")
```

That gives your tests three cases: no `capabilities` at all, `capabilities` with that entry empty, and a fully populated path. Passing the outer check says nothing about the inner entry, so it needs its own guard.